**The Claude Cookbook notebook on agentic search benchmarks**

"Reproduce Claude's agentic search benchmark scores in the Messages API" is a Claude Cookbook notebook published on June 25, 2026. It builds a Python harness on the public Messages API from programmatic tool calling, server-side compaction and task budgets. The notebook states that running this configuration over the full DeepSearchQA-900 and BrowseComp-1266 question sets reproduces the scores published in Claude's model cards. Its live cells run only three demo questions and do not re-execute the full run. A complete 900-question benchmark costs a few hundred dollars and takes a couple of hours at moderate concurrency.